**Q: If I switch Support contacts off in our Claude Enterprise settings, that removes the restriction and lets everybody reach Anthropic's human team, right?**

It does the opposite. When the Support contacts toggle is off, no one in your Claude Enterprise organization is routed to a human at Anthropic, and all users receive AI support only. Turning it off is how a Primary Owner or Owner stops routing anyone to human support. If your goal is for more people to reach the human support team, leave the toggle on and select the groups whose members should have that access. You can also check Always include Admins and Owners to cover everyone who holds those roles.